**What fields does `statusLine` take in Claude Code? I want it to refresh on a timer, and my script already prints the vim mode.**

The value is an object whose `type` is `"command"` and whose `command` is the string to run. Three optional fields cover the rest:

- `padding`: spacing, counted in characters.
- `refreshInterval`: re-runs the command periodically, given in seconds. The lowest allowed value is `1`.
- `hideVimModeIndicator`: a Boolean that hides Claude Code's built-in vim mode indicator, meant for scripts that render `vim.mode` on their own.

For your case, with a placeholder script path:

```json
{
  "statusLine": {
    "type": "command",
    "command": "~/my-statusline.sh",
    "refreshInterval": 5,
    "hideVimModeIndicator": true
  }
}
```

With `allowManagedHooksOnly` on, or `disableAllHooks` set outside managed settings, only the managed value runs.